Hana has just joined an agency that manages several clients' ad accounts. On her first day she needs to hook up the right accounts in Claude, and later she will want to see what is connected and how much of the plan is left.

The Adspirer Social Ads plugin, made by Adspirer, has a command for each moment. To begin, she runs:

```
/setup
```

It connects Meta Ads (Facebook and Instagram) and TikTok Ads to Adspirer, lets her choose the accounts to work on, and gives a first look at what is running.

Whenever she wants to check in afterward, she runs:

```
/status
```

That command shows which Meta and TikTok ad accounts are connected and active on Adspirer Social Ads, and how much of her plan's usage is left.